**Checking which model Claude Code is using**

With three ways to select a model in Claude Code (the `/model` command, the `--model` flag and the `ANTHROPIC_MODEL` environment variable), you may lose track of which Claude model a session is running. To look it up, type `/status` inside Claude Code. The check is available whenever you want it, and it reports the current model.